**An untrusted issuer on the mail certificate in self-hosted Managed Agents**

Who signed the mail server's certificate matters to a self-hosted Claude Managed Agents server. When the signer is an authority outside the ones the server trusts, you can replace the certificate with one from a trusted authority, or keep your own authority and configure the server to trust it, and then restart. Both the server log and `check-mail` identify the case with the words `the certificate is signed by an authority this host does not trust`.